Three iterations is the limit that applies to an outcome in Claude Managed Agents (beta) when you don't specify one. The limit can be raised as far as 20. An outcome is the rubric-graded target result that an agent revises its work toward, and the setting that changes the limit is `max_iterations`, placed optionally on the `user.define_outcome` event, for example `"max_iterations": 5`.